Before letting his team adopt a new Claude Code add-on, a platform architect at an insurance firm asks a simple question: has anyone run it against a real cluster, and how did it go? For the Oracle AI Data Platform Workbench Spark Connectors plugin, which provides Spark connector skills for Claude Code, the marketplace listing on claude.com gives an answer. It states that the plugin was live-validated on the workbench `tpcds` cluster, which ran Spark 3.5.0. The reported outcome was "17 PASS / 4 ship-as-is out of 21 test rows." These figures are the listing's own claim. They apply to that cluster and that Spark version, so the architect records them in his review together with the `tpcds` cluster name and Spark 3.5.0, noting that 17 rows passed and 4 were marked ship-as-is.